# Exercise: find the fault in each tool result

Each item describes a reply from an application running the Claude API's browser use tool (`browser_toolset_20260801`). The `browser_state` content block is where the application reports its tabs.

1. Three tabs are open. A click changes one title, and `tabs` lists only that tab.
2. `tabs` has two entries, neither with `"active": true`.
3. A click opens a tab that stays open. `state_changes` has its `tab_opened` entry, but `tabs` omits it.
4. `new_tab` opens `tab-5` and reports `tab_opened` for it, while `tab-1` is marked active.
5. `switch_tab` arrives with a `tab_id` containing a newline, and the reply is a normal block.
6. A failed call returns `is_error: true` along with a block containing `"state_changes": []`.

## Answers

1. `tabs` is the complete inventory after the call, so all three tabs belong in it, each with its `tab_id`, `title` and `url`.
2. A non-empty `tabs` needs exactly one active entry. An empty array would be acceptable if no tabs were open.
3. Every tab opened by the call and still open at its end gets a `tab_opened` entry, and its `tab_id` must appear in `tabs` too. Download events share `state_changes`.
4. After `new_tab`, the single `tab_opened` entry must name the tab marked `active: true`.
5. The API copies `input.tab_id` into `Switched to tab {tab_id}` (and into `Closed tab {tab_id}` for `close_tab`). An identifier that is empty, over 4,096 characters, or contains control characters or Unicode line or paragraph separators calls for an error result.
6. This reply has two faults. An error result never carries the block, and an empty `state_changes` array is rejected. Omission is how "nothing to report" is expressed. The block also appears at most once per result, and only in answers to browser member calls.